In-house users drafting or triaging a cease-and-desist letter normally don't have to pick a matter, because per-matter workspaces are off for them by default (`Enabled` is `✗`) and practice-level context applies. A choice is needed only if workspaces are turned on and none of the matters is active. The user then either says `practice-level` or selects a matter with this command:

```
/ip-legal:matter-workspace switch <slug>
```

This check belongs to the `cease-desist` skill in the ip-legal plugin of Anthropic's claude-for-legal repository.